**Comparing options for a long Claude API conversation: message thread, context editing, compaction**

Long conversations attract three features of the Claude API, and they act on different things.

| Feature | What it does | Does the model read less? |
|---|---|---|
| Message thread (`thread` field) | Calls after the first send only new messages | No |
| Context editing | Clears older content on the server | Yes |
| Server-side compaction | Summarizes history | Yes |

A thread's natural workload is a long run of calls over one append-only history, with something costly in each upload (a long accumulated prompt, big payloads, a slow uplink), and with pauses between calls, tool time and user think time included, that end before the thread does.

That is the same territory where context editing and compaction are wanted, so check the thread's unsupported features before combining them. If the thread rules out a technique that the workload depends on, test the two as rival configurations: one run with the thread, another with the excluded technique. If a substitute is used in place of the excluded technique, the model now reads something different, and recall has to be checked on the eval again.

The review extends past history management. Because a thread keeps part of the request fixed, mid-conversation changes clash with it as well: routing to another model, changing top-level effort or thinking, or editing `system` or `tools`.

Run the comparison over complete conversations, either on the eval or with the application's own timers, since every continuing call needs the previous response's ID. Leave prompt caching enabled in the threaded version and in the unthreaded one.